**Picking a large multi-agent job back up**

When a big job that Claude Code has divided among many agents fails partway, or the user halts it, starting over is no longer required. Pressing the `p` key inside `/workflows` continues the job. The feature that divides work this way is called workflows, and Anthropic added the resume option to it in the week of December 7–11, 2026.